A marketing agency on Claude Enterprise is moving its staff off personal Claude accounts, and account director Sofia asks the admin for a favor. Her team is in the middle of a campaign, so she'd like them to get 60 days, or at least have the clock start when each person first sees the notice.

Neither is possible with domain claiming, the Enterprise-only feature that migrates personal Free, Pro and Max accounts on a verified domain into the company workspace. The migration window is always 30 days from the date the admin initiates the claim, and a custom deadline can't be set. The deadline is a single date for the claim, shared by every account the claim covers. It isn't a rolling per-user timer.

What the admin does control is the day the claim is initiated, so the agency can choose that date with Sofia's campaign in mind.